**Linked billing unlinks: no notice to the developer**

Linked billing, the Claude Platform beta feature that lets an app bill Claude API requests to a customer's organization, doesn't tell the app developer when a customer unlinks. Anthropic sends the developer no webhook event and no email. The unlink takes place on the customer's Linked platforms page in the Claude Console, outside the app's product. The app has to check for itself whether its customers are still linked, and the developer decides how often to do so.